**Low rep count, odd result, and a draw**

*Claude app eval, hill-climbing, few reps per case. Two questions. Test went up while train dropped: keep? Separately, two rounds tie: which one?*

For the first, run it again before deciding. A rep is one repeated run of a case, and with few of them a round where train falls and test rises is treated as noise. The change is kept only when a second run reproduces that pattern.

The second has a fixed rule: a tie goes to the later round. If round 2 and round 5 come out level, round 5 is the one to prefer.